**Q: I maintain an MCP SDK targeting `2025-11-25`. I see no `extensions` capability in the schema, and users keep asking for it. Are we non-conformant without it?**

No, you can be conformant without it. For Model Context Protocol versions `2025-11-25` and earlier, the `extensions` capability field is not part of the published schemas, and supporting it is not required for conformance. Extensions became official only in version `2026-07-28`.

Supporting it is still encouraged. If your SDK can carry `capabilities.extensions` through the `initialize` handshake, doing so helps extensions work consistently across protocol versions. In practice that means carrying `params.capabilities.extensions` in the client's request and `result.capabilities.extensions` in the server's response, which many SDKs, clients and servers already used before the field became official.